PingFederate setup for Claude single sign-on generally follows three steps, although configurations vary significantly by version and deployment. The admin creates a new SP Connection using the SP (service provider) metadata from the WorkOS setup flow in Claude's Identity and access settings. The Attribute Contract is configured to include `email`. In the Adapter Mapping, the email attribute is mapped to the person's primary email field.